**A Claude join link that stopped working after 90 days**

If a link for joining a Claude Team or Enterprise organization was posted long ago and newcomers can no longer get in with it, its age may be the cause. These links last 90 days, counted from creation, and then lapse on their own. The fix is for an admin to regenerate the link and share the new one. This is the automatic expiration of Claude's invite links.